**Pointing at files that ship inside a Claude Code plugin**

A hook, monitor, or server that runs something packaged with its plugin, whether a script, a binary, or a config file, needs the absolute path of the installed version. Claude Code provides it through `${CLAUDE_PLUGIN_ROOT}`. In a monitor command the variable is wrapped in double quotes so that a path with spaces stays one word:

```json
"command": "\"${CLAUDE_PLUGIN_ROOT}\"/scripts/poll-deploy.sh"
```

Don't store lasting files there, since an update gives the plugin a different path. Write those to `${CLAUDE_PLUGIN_DATA}` instead.